Dispatchers at a plumbing company use a PHP scheduling tool in which Claude rewrites rough job notes. When one call hung, a dispatcher stared at a spinner for minutes. The developer wants most calls to give up after 20 seconds, while the longer end-of-day recap gets a full minute.

Non-streaming requests in the Anthropic PHP SDK time out after 10 minutes unless told otherwise. The `timeout` request option replaces that limit, and its unit is seconds. It works on the client as a default for all requests, or on one call:

```php
use Anthropic\Messages\Model;
use Anthropic\RequestOptions;

$client = new Client(requestOptions: RequestOptions::with(timeout: 20));

$recap = $client->messages->create(
    maxTokens: 1024,
    messages: [['role' => 'user', 'content' => 'Recap the jobs below.']],
    model: Model::CLAUDE_OPUS_5_6,
    requestOptions: RequestOptions::with(timeout: 60),
);
```

Timeouts are among the errors that the SDK retries, up to two times by default, so the total wait can exceed a single timeout.